A university research administrator has heard that a federal document can shield investigators from having to name trial participants, and he wants to know what law stands behind it and where to read more. The FDA clinical protocol template in the clinical-trial-protocol skill, part of Anthropic's anthropics/healthcare repository, gives the citation in Section 10.1.3.

The document is a Certificate of Confidentiality (CoC), which may be necessary for some studies. The template states that authorization comes from the National Institutes of Health (NIH) through section 301(d) of the Public Health Service Act (42 U.S.C. 241(d)). That provision, it says, gives the Secretary of Health and Human Services the authority to protect the privacy of study participants. For more details, it refers readers to the NIH Certificate of Confidentiality Kiosk. The skill's README warns that generated protocols do not substitute for legal review.